New features and security fixes do not arrive automatically in a copy of Claude Code that was installed through Homebrew, so you upgrade it yourself. Which upgrade command is right depends on the installed cask, and you run the one with the matching name:

```bash
brew upgrade claude-code
```

```bash
brew upgrade claude-code@latest
```

This manual step belongs to the Homebrew install method for Claude Code, whose install command is `brew install --cask claude-code`.